**Decision guide: which call should an MCP app widget make?**

An MCP app widget is HTML that runs in a sandboxed iframe inside the chat and works through an `App` object from `@modelcontextprotocol/ext-apps`. The widget-templates reference of the `build-mcp-app` skill (mcp-server-dev plugin, anthropics/claude-plugins-official) assigns a different mechanism to each situation.

**The widget only shows something.** Charts and previews are display-only widgets. They render and stay put, with no call to `sendMessage` at all.

**The user changes a cart or a selection.** Send that state through `updateModelContext`. Claude is informed of the change silently, and the chat does not fill up with messages.

**The user finishes.** Terminal actions such as "checkout" or "done" are what the carousel guidance reserves `sendMessage` for. The call posts a message in the user role, as the confirm-dialog template shows:

```javascript
app.sendMessage({ role: "user", content: [{ type: "text", text: "Confirmed." }] });
```

**The user follows a link to another site.** Call `app.openLink`. The sandbox blocks both `window.open` and `<a target="_blank">`, so neither works as an outbound link.

**The user needs to know why Claude chose an item.** This information flows toward the user and travels in the item data. Each carousel item carries a `note` field with Claude's reasoning, and the card displays it as a small callout.

A shopping carousel combines four of these cases. A shopper reads the `note` on a card, opens an outside page through `app.openLink`, adds two items while `updateModelContext` keeps Claude current, and presses a checkout button, which is the one moment the widget calls `sendMessage`.